**Designing an operations agent on the Claude API. Between deployments, incidents and code review we've sketched 24 Agent Skills. Will that fit in one call?**

No. The maximum is 20 Skills for each API request, so 24 is four too many. Two options are worth considering.

The first is consolidation: fold narrow Skills into broader ones, doing so only when evaluations confirm that the broader Skill performs equivalently to those it replaces. The second is routing by task type: an incident request goes out with the incident Skills, and a code review request goes out with a different set.

Fitting within 20 doesn't settle the design. Each Skill's name and description competes for attention in the system prompt, so measure recall accuracy with your evaluation suite as the set grows.